**`test-forbidden.md`: sample command for bash security**

`test-forbidden.md` is a sample Claude Code slash command from the testing-strategies reference of the command-development skill (plugin-dev plugin). It mismatches its permissions and its body: `allowed-tools` lists only `Bash(echo:*)`, while the body tries to run `ls -la /` through the inline !` syntax. Invoking `/test-forbidden` should fail or be blocked, and the tester looks for a permission-denied message or another appropriate error.

```bash
cat > .claude/commands/test-forbidden.md << 'EOF'
---
description: Test forbidden command
allowed-tools: Bash(echo:*)
---

Trying forbidden: !`ls -la /`
EOF
```